After a deploy, nobody on a release-notes generator's team can say for certain which credential ended up in which environment. The product sends customers eligible for zero data retention (ZDR) through one Claude API workspace and everyone else through another, so a swap would misroute traffic. The `anthropic-workspace-id` response header settles it.

Send one request through each workspace, read that header from the response, and confirm that it matches the ID of the workspace the request was meant to use. The choice of model matters for this test: until ZDR access is on, use a model that doesn't require data retention. Before then, a request through the eligible customers' workspace to a model covered by the ZDR terms returns a `404` or `400` error.